**For one group, I have a total on the "Chat and Cowork unified" line. How do I relate it to their chat versus session work?**

That line reports most usage for Claude Enterprise members on unified Claude, which combines chat and Claude Cowork. Begin with the Analytics API usage and cost data (beta) to get the group's total on the unified line by member and day. Then take the same members and days from the Analytics API activity data, which splits them into chat and sessions, where sessions are cloud sessions for agentic work and the Cowork desktop app. Finally, OpenTelemetry supplies an estimated cost for each request in a cloud session. You come away with the group's total, its activity split, and an estimate for the sessions within it. The Primary Owner alone can enable the Analytics API.